A football commentary bot begins each match told, in the top-level `system` field, to write three-sentence updates. At the penalty shootout the app wants one-liners, and after the final whistle it wants full paragraphs. The developer fears that three contradictory length rules will confuse the replies.

The Claude Messages API defines an order for this. A mid-conversation system message, meaning a `role: "system"` entry inside `messages`, takes precedence over a conflicting instruction in the top-level `system` field for the turns that come after it. Between system messages that conflict, the later one prevails.

So the app appends "Write one-line updates." at the shootout, which overrides the three-sentence rule from there on, and appends "Write full paragraphs." at the end, which overrides both. Each goes directly after a `user` turn, and neither the opening prompt nor the earlier message has to be edited.